**Q: Before I enable the new Claude projects for my org, is there anything else that has to be switched on first?**

Yes, two things. The new version of Claude projects, a public beta on Team and Enterprise plans, needs Chat and Cowork unified, which is found in Organization settings > Capabilities. It also needs Claude Code cloud sessions turned on.

Team plans have a date to know about: Chat and Cowork unified turns on by default on December 1, 2026, unless an admin chose "Keep disabled." If an admin in your Team organization made that choice, the setting won't switch on by default, and it needs to be on for Projects to work.